**Where the cryptographic details are written down**

For a lunchtime talk about how their chess-coaching app is built, a developer wants one slide on the cryptography behind using the team's own key with Claude. He understands the overall design but has nothing to cite on standards.

The feature is customer-managed encryption keys (CMEK) on Claude Platform. Its design is envelope encryption: Anthropic's data keys encrypt stored data, and the customer's key, held in AWS KMS, Google Cloud KMS, or Azure Key Vault, wraps those data keys. For cryptographic standards such as FIPS, the reference is the CMEK whitepaper, found in Anthropic's Trust Center at https://trust.anthropic.com/resources. Any statement about FIPS on his slide should be taken from that whitepaper, not inferred from the envelope design.